Verification links for Enterprise Frontier Safeguards (EFS) drop out of a platform's work once it has marked a customer as eligible. On Claude Platform, the platform doesn't create one for that customer and doesn't send one, because Anthropic accepts the mark in place of its own verification. The same goes for the Verification Portal link (https://portal.anthropic.com): the Claude Console might show it when a user profile is added or marked, yet the platform doesn't need it for a marked customer.